A new essay-feedback service is joining an online tutoring platform where older services already have SPIRE identities. The developer opens the Claude Console to grant it Claude API access and is unsure which identity to enter.

With Workload Identity Federation and SPIRE, each workload that calls the Claude API needs a SPIRE registration entry. The entry maps the workload's runtime selectors, such as a Kubernetes namespace and service account, to a SPIFFE ID, a URI of the form `spiffe://<trust-domain>/<path>`. That ID becomes the `sub` claim of the JWT-SVID, the signed token that the workload presents to Anthropic.

On the Anthropic side, a federation rule matches the workload's SPIFFE ID, and the ID goes in the rule's `subject_prefix`. A workload that is already registered only needs its ID noted, for example `spiffe://prod.example.com/ns/inference/sa/worker`. The new service must be registered first.